`computer_20251124` is the earlier version of Claude's computer use tool on the Claude API. The newer version is a toolset named `computer_toolset_20260801`. Anthropic documents migration steps that lead from `computer_20251124` to `computer_toolset_20260801`, so an existing integration built on the earlier identifier has a described path to the toolset version.